The cite-check notice in a `/deposition-prep` outline (litigation-legal plugin, Anthropic's claude-for-legal repository) warns that rule citations (FRCP 30, state equivalents, local rules, standing orders) and any case law in the outline were generated by an AI model. Each must be verified against Westlaw, CourtListener or the user's research platform, confirming currency and scope, before use at the deposition. Source tags such as `[Westlaw]` or `[web search — verify]` show where a cite came from. Cites with `verify` tags carry higher fabrication risk and should be checked first.